A long prompt or a lengthy conversation tends to cost a Claude Enterprise organization more than a short one. The reason lies in what gets measured. Claude breaks text into small chunks and counts them, both in the input it reads and in the response it writes. Those chunks are called tokens, and Claude Enterprise measures consumption in them.